Where can a Messages API request run Claude Fable 5.2 in fast mode? The Claude API supports it, and so do both forms of Claude Models on Google Cloud, Google managed and Anthropic managed. Claude Mythos 5.2 also gets the mode in Messages API requests, though its platform list should be checked on its own. The fourth platform for Claude Fable 5.2 is Claude in Microsoft Foundry, limited to deployments hosted on Anthropic and using a dedicated model ID, `claude-fable-5-2-fast`.